**Can my create and continue calls for Claude message threads share one `except` block? The handling feels like it should be the same.**

They tolerate different errors, so keep them apart. With message threads (beta `message-threads-2026-08-12` on the Messages API) in Python, a continue request handles four codes: `thread_not_found`, `thread_already_continued`, `thread_continue_in_flight` and `thread_unsupported_request`. Any other `anthropic.APIStatusError` is re-raised.

A create request, which starts a thread with the full conversation, handles only one code:

```python
except anthropic.APIStatusError as e:
    if error_code(e) != "thread_unsupported_request":
        raise
    threaded = False
```

`error_code` is your own function that reads `error.details.error_code` from the error body, and `threaded = False` turns threading off for the conversation. An error with no code matches none of these values, so it reaches the caller on both paths.